**Q: To give my `search_orders` tool an extra parameter mid-chat, do I have to remove it first and add it back as `search_orders_v2`?**

No removal or rename is needed. With the Claude API beta `inline-tools-2026-09-15`, append a `role: "system"` message containing a `tool_addition` block that defines `search_orders` again, in full: name, description and the new `input_schema`. A definition that differs from the current one replaces the tool from that message onward, and the same method works for a changed description. Leave the `tools` array and the earlier messages as they were. One limit applies: the name has to stay with the same type of tool. Reusing `search_orders` for a different type of tool returns a 400.